An engineer maintaining a chat widget for a property agency prints the agent's words as they are generated. After she asked the agent for typed JSON, the JSON did not show up among the printed text, and her status line announced a tool that she had never added.

This is how the Claude Agent SDK streams structured output. With partial messages enabled (`includePartialMessages: true` in TypeScript), the JSON arrives through a tool call named `StructuredOutput`, so it appears as that call's `input_json_delta` chunks, which carry tool input. A handler that reads only `text_delta` events does not see it. Her code can check the name when a block starts:

```typescript
if (
  event.type === "content_block_start" &&
  event.content_block.type === "tool_use" &&
  event.content_block.name === "StructuredOutput"
) {
  console.log("Preparing result...");
}
```

Here `event` is `message.event` on a `stream_event` message. The chunks are unvalidated, and only the final `ResultMessage.structured_output` holds the validated result.